Print-ready proofs at a packaging printer take about 90 seconds to build on an internal MCP server, which Claude calls through the Claude Enterprise MCP tunnel stack on Helm. The developer wants a proof that is half built to get the chance to finish when the stack's pods are replaced.

The chart value for this is `gateway.drainSeconds`. It sets the time that a stopping tunnel client gives open calls to end. Its default of 60 seconds is shorter than a proof job, so the developer raises it under the existing `gateway` key in `values.yaml` and applies the change:

```yaml
gateway:
  drainSeconds: 120
```

The value can go no higher than 300 seconds, so five minutes is the longest wait that a stopping tunnel client can offer.